# Review comments: pull request adding a zoom tool for chart questions

The pull request adds a Python zoom tool modeled on the Claude Cookbook pattern for `claude-fable-5`. Claude calls `zoom(x1, y1, x2, y2)`, and the application returns a magnified crop of that region. Three changes are requested before merge.

**1. The image is sent without pre-resizing.** Images that exceed the model's limits are scaled down automatically before Claude sees them, and the pixel coordinates that Claude emits refer to the image it saw. The crop can then land on the wrong area. Please resize first with `resized_size()`, the reference implementation in Anthropic's public docs, as the cookbook does. After that, Claude's coordinates map 1:1 onto the image held by our code.

**2. The loop ignores why a response ended.** The current code treats any response without a zoom call as a finished answer. The cookbook's agentic loop includes stop-reason handling, which prevents long, thinking-heavy turns from truncating silently. Please add that handling, so that a cut-off turn is never passed along as complete.

**3. Chartography questions were copied into the training data folder.** Chartography is the Surge AI chart-reading benchmark on which the cookbook evaluated its zoom tool. It is a held-out evaluation set and must not be used for training, and the canary string in its dataset card exists for that reason. Please remove the files from that folder. The rights also differ by part: Surge AI holds the copyright on the prompts, golden answers and metadata and licenses them under CC BY 4.0, while the chart images taken from the web still belong to their original rights holders.